Managing watchlists, price alerts, portfolio groups and savings plans at Scalable Capital is possible from a conversation with Claude. These four management tasks are distinct from simply reviewing portfolios, cash or transactions, and distinct again from preparing buy and sell orders. All four are offered by the Scalable Capital plugin, found in the Claude marketplace on claude.com, once the user has authorised the link to their Scalable account.